**Q: Piped text into `claude -p` to run a skill. Got "didn't run a shell command that reads piped text". Fix?**

Drop the pipe. When a Claude Code skill or command reports that it `didn't run a shell command that reads piped text`, run it again with nothing piped in, and put your input on the command line after the command name:

```bash
claude -p "/<name> <arguments>"
```

Replace `<name>` with the skill or command name and `<arguments>` with what you want to pass. The `-p` flag is the short form of `--print`. One warning comes with this fix: type only arguments you trust. Pasting the same text into the argument slot is appropriate only if you trust that text.